**I assumed Anthropic doesn't commit to how long any Claude model stays around. True?**

That assumption is mistaken. Claude Platform publishes retirement commitments for every Claude model on its "Model deprecations" page, which also lists each model's lifecycle status. The link is https://platform.claude.com/docs/en/about-claude/model-deprecations.

Claude Opus 5 shows what these entries mean in practice. It was released on July 24, 2026, its status is Active (legacy), and its retirement is set for not sooner than July 24, 2027. That wording names the earliest possible date, not a fixed shutdown day. The model remains available, though you should consider migrating to Claude Opus 5.6, the current Opus model.